**I'm defining a small config object for the built-in document Skills on the Claude API. Which fields does each entry have?**

Model three fields: `type`, `skill_id` and `version`. A pre-built Agent Skill appears in the `container.skills` list of a Messages API request as an object like this one, which selects PowerPoint:

```json
{"type": "anthropic", "skill_id": "pptx", "version": "latest"}
```

The `type` value `"anthropic"` marks the Skill as Anthropic-managed. The `skill_id` is the Skill's identifier, and `pptx` identifies the PowerPoint Skill. The `version` says which version to use, with `"latest"` meaning the one published most recently. The entry is only part of the request: you also need the code execution tool in `tools` and a model that supports that tool.